An in-house team weighing whether to acquire a company needs a profile that evaluates the target, and it will accept a denser document than other readers might. One to two pages is therefore the default, since such teams won't penalize a second page as long as the content is substantive. That profile is the Corporate Development (Corp Dev) tear sheet, defined in a reference file of the tear-sheet skill that ships with the S&P Global plugin in the `anthropics/financial-services` repository on GitHub.